A create request that uses `agent_with_overrides` writes nothing back to the agent in Claude Managed Agents (beta). Agents are versioned resources, yet the overrides neither modify the agent resource nor add a version to its history. They take effect in the session that the request creates and nowhere else. Another session referencing the same agent runs as if the overridden session did not exist.